Skills for Claude are sets of instructions, packaged as simple folders, that teach Claude specific tasks or workflows. Anthropic's "Complete Guide to Building Skills for Claude" states that they work well with capabilities already built into Claude. The guide names two such built-in capabilities as examples: code execution and document creation.